Tomasz is the only developer at a small nonprofit. This month he has to design a volunteer scheduling feature, write it, track down a crash that appears on Mondays, and get the release out. There is nobody to share any of those stages with, and he would like help across all of them without changing where he works.

The Anthropic product for building software with Claude is Claude Code. It covers planning, writing, debugging, and shipping code, and it does so wherever a developer codes. Tomasz can plan the scheduling feature with Claude Code, write the implementation, debug the Monday crash, and ship the release with the same product. To learn it, he can turn to Claude Academy at academy.claude.com, where Anthropic's education team offers free material on Claude Code.